**Theme loads, but silently and with no speaker button**

A Claude Code mod's theme can apply in the Claude Desktop app's Code tab (v2.1.329 or later) while its sound is missing. One cause is an out-of-range number in `sound`, such as a layer's `gain` above 1. The first `$.theme.set` call is refused, and a `catch` block that logs the message and sets the theme again without `sound` produces exactly this result. Read the logged line in the transcript and fix the field it points to, for example `sound.cues.done.layers[0].gain is a number, 0 to 1`.

```javascript
} catch (error) {
  $.ui.log(error.message)
  await $.theme.set({ overrideColorScheme: 'dark' })
}
```